Imagine an internal dashboard that shows rate limits for a Claude Platform organization and for each of its workspaces. It needs endpoints that report those limits at both levels, ideally with a way to filter the results. Claude Platform supplies such filterable report endpoints through the Rate Limits API, documented at `https://platform.claude.com/docs/en/manage-claude/rate-limits-api.md`.